**`X-Api-Key` and `Authorization`: two valid homes for a Claude API key**

`X-Api-Key` and `Authorization` are both headers from which the Claude API accepts an API key. The difference between API versions lies on the client side. Anthropic SDK and `ant` CLI releases for API version `2026-10-21` choose the bearer form, where the earlier releases chose `X-Api-Key`. API keys given to the SDKs' Foundry clients are an exception and keep `x-api-key`.

```text
# Earlier releases
X-Api-Key: <key>

# Releases for 2026-10-21
Authorization: Bearer <key>
```